The volunteer who maintains a sailing club's race-results tool wants to send a text file of finish times to Claude Platform. Every other call in the script posts JSON, so the volunteer starts escaping the file's lines into a JSON string.

That work is unnecessary, because a file upload over raw HTTP is a form request. It goes to `POST https://api.anthropic.com/v1/files` with a form field called `file`, which cURL writes with `-F` and an `@` in front of the local path:

```bash
curl -X POST https://api.anthropic.com/v1/files \
  -H "x-api-key: $ANTHROPIC_API_KEY" \
  -H "anthropic-version: 2026-10-21" \
  -F "file=@path/to/file.txt"
```

The common Claude Managed Agents headers include `Content-Type: application/json` and the beta header `anthropic-beta: managed-agents-2026-04-01`. The upload sends neither, so the script spells out the two headers above rather than reusing its shared set.